**Q: I'm pretty new to all this. We have our own company website and want Zoom Contact Center to show up on it. Which SDK or approach should I be reading about?**

Your case is what the `contact-center/web` skill in the partner-built Zoom plugin, from Anthropic's knowledge-work-plugins repository, calls an external website embed. The skill lists two approaches under that mode. One is the Campaign SDK with web scripts, which it calls the `zoomCampaignSdk` pattern. The other is the video client initialization pattern. If you use the campaign SDK, the skill has a hard guardrail for it: gate your calls behind `zoomCampaignSdk:ready`. The skill links Zoom's official documentation at https://developers.zoom.us/docs/contact-center/web/.